**Comparison: Three Ways the PaidSync GA4 Plugin Deals with Key Events**

Google Analytics Skills by PaidSync.ai, a plugin in the Claude marketplace, offers Google Analytics 4 (GA4) skills for property audits, key events checks, traffic drop diagnosis, paid traffic quality, results recaps and tracking fixes. Three of its skills deal with how key events are set up, and they differ in breadth and in purpose.

| Skill | Purpose | What it covers |
|---|---|---|
| `ga4-property-audit` | Audits a GA4 property end to end | Key events as one item among property settings, data streams, enhanced measurement, data retention, custom dimensions, the Google Ads link and internal traffic |
| `ga4-key-events-check` | Checks that key events count real results | Which events are key events, whether each fires, double counting, counting method, events firing on page load |
| `ga4-tracking-fix` | Fixes setup problems found in an audit | Marking or unmarking key events, registering custom dimensions, linking Google Ads, setting data retention, adjusting enhanced measurement |

The audit is the widest of the three, because it spans the whole property. The key events check is narrower and concentrates on one question, namely whether the events being counted as key events reflect real results. An event that fires on page load, or one that is counted twice, is the kind of issue it examines.

The fix skill differs from both in that it changes the setup, and it does so one approved change at a time. Its fixes line up with items on the audit's list: key events, custom dimensions, the Google Ads link, data retention and enhanced measurement each appear in both.